After 60 seconds of session idleness, a default `ant` CLI worker in self-hosted Claude Managed Agents (beta) stops waiting: `ant beta:worker poll` goes to the next work item, while `ant beta:worker run` exits. Time that a session spends idle with a `requires_action` stop reason does not add to this clock. The flag behind the limit is `--max-idle`, whose default is written `60s` and whose value `0` disables the timeout. It affects `poll` only when no `--on-work` script is used.

```bash
ant beta:worker poll --max-idle 120s
```